`mcplogsearch` is the prefix shared by six of the ten tools that the Rapid7 Platform MCP plugin lists in the Claude marketplace. The plugin connects an AI product to the user's Rapid7 data. By the verb in each name, one tool uses `inspect`, two use `list` and three use `query`:

```
mcplogsearch.mcp_log_search_inspect_log
mcplogsearch.mcp_log_search_list_logs
mcplogsearch.mcp_log_search_list_pcqs
mcplogsearch.mcp_log_search_query_logs_poll
mcplogsearch.mcp_log_search_query_logs_start
mcplogsearch.mcp_log_search_query_pcq
```